**Q: I've worked on one model organism for years and know it inside out. My sense is I should anchor my next project on the organism and stay flexible about what I ask. Does the bio-research plugin agree?**

Yes. The Parameter Fixation Strategy reference in Anthropic's bio-research plugin calls this choice fixing the system, with the question and the tool left to float. It says the choice is good if you are an expert in the organism, tissue or cell type. According to the reference, holding the system constant enables you to ask multiple questions and try various tools. Its illustrative example comes from a fly researcher: "I study *Drosophila* neural development; I'll let the specific questions and methods emerge".